Which role should a message carry when it hands Claude the answer from a tool that your application just ran? On the Claude API, the role is `user`. There is no need to look for a `tool` or `function` role, because those belong to other APIs that treat tool use separately. Build a message with `"role": "user"`, and put the output in its content array as a block of type `tool_result`. If the same message also holds text, the `tool_result` blocks must come first.